**All I have is the repo: prompts, templates, no usage reports. Must I guess token counts from character length to estimate Claude API cost?**

No guessing is needed. The Claude API has `count_tokens`, which returns the number of tokens in a prompt or a file without running inference, so the model generates nothing. Run the prompts and files that your code sends through it, and use the counts as the token figures in a baseline, the current cost per task that later savings are measured against.

Multiply those counts by rates fetched from Anthropic's Pricing page, and label the result an estimate. If a monthly bill is known, compare the estimate with it as a sanity check.